**Can a Claude Code mod override any permission decision by allowing the call in `tool.check`?**

No, not every one. The `tool.check` mod event fires once the `PreToolUse` hooks, the hooks configured in settings files and in plugins' `hooks/hooks.json`, have run for the tool call. Coming later doesn't give it the last word on everything: Claude Code has permission rules and `PreToolUse` hook decisions that an `allow` from a `tool.check` hook can't replace.

If you're writing a mod that approves tool calls at `tool.check`, don't count on its `allow` to let every call through.